**Avoiding guessable identifiers in stateful MCP tools**

If the identifier that a tool hands out for a cart or a database transaction has internal structure encoded in it, it invites whoever receives it to parse it or to guess other values. A Model Context Protocol (MCP) server avoids this by returning identifiers that expose no such structure. The non-normative advice on stateful tools in MCP version 2026-07-28 lists this consideration for handles under the name opacity.